**Timeline: one @mention through the Linear × Claude Managed Agents bridge**

The `managed-agents/linear` quickstart in anthropics/claude-quickstarts connects Linear's Agent Platform to Claude Managed Agents. A single request moves through it in this order.

1. **The event arrives.** Linear sends an `AgentSessionEvent`, and a 10-second clock starts. If no `agentActivity` is posted in that window, Linear marks the session failed. A minimal activity is enough:

   ```
   {type: "thought"}
   ```

   The quickstart's skill.md says to post it before creating the Managed Agents session.

2. **Kickoff.** `src/agent.ts` writes `linear_route_sig` into the session's metadata. This is an HMAC covering the Claude session ID, the Linear session ID and the organization ID, keyed by a secret derived from `LINEAR_CLIENT_SECRET`, which stays on the bridge.

3. **The session goes idle.** Anthropic calls the bridge's webhook. `src/managed-agents-webhook.ts` recomputes the HMAC and does a constant-time comparison, and nothing reaches Linear until that check passes.

4. **Immediately after verification.** The bridge takes a per-session lock. It also keeps an in-memory record of sessions it has delivered. Both exist because the remote delete of the signature can fail, and because two idle events for one session have different event ids.

5. **A duplicate lands mid-flight.** Anthropic retries a failed delivery with the same top-level `event.id`, which makes that field the idempotency key. A copy that arrives while the first attempt is still running receives a 503. A 204 would mark the event delivered while its outcome was still unknown.

6. **Handling finishes.** Only now is the `event.id` marked as handled. Had the handler thrown, the retry would need to be processed, or the reply would be lost.